Grace built a dashboard of Claude Code permission prompts from `claude_code.safety_event` records alone, and its totals are lower than what her engineers remember answering.

Some calls have no safety event in Claude Code's OpenTelemetry export, so she must check their `tool_decision` event:

- a call approved at a prompt with no category, meaning no `category` value names its check
- a call that a `canUseTool` callback or `--permission-prompt-tool` tool approved at a prompt only a `PreToolUse` hook required
- an `AskUserQuestion` or `ExitPlanMode` call, declined or not

The exception is a `"sandbox_network"`, `"sandbox_other"`, or `"hook_review"` safety event sent after such a call runs.

All of this describes v2.1.307 through v2.1.311, where sessions that fetch feature flags also stop sending safety events at their next refresh. Claude Code v2.1.312 and later don't send them, and no setting turns them on.